# Briefing for reviewers of `anthropic_telemetry_destination` changes

`anthropic_telemetry_destination` is the Anthropic Terraform provider's resource for an OpenTelemetry destination, an endpoint that receives spans from an organization's workspaces. Four kinds of edit to its configuration can do something other than what the author expects.

**Deleting `content_mode` does not stop content export.** This setting in the `traces` attribute determines what spans contain. When it is removed from the Terraform configuration, the destination holds on to its current value, so one set to `content` keeps exporting content. The change takes effect only when the value is explicit:

```terraform
traces = { content_mode = "metadata_only" }
```

**Deleting `enabled` does not restore traces.** The Boolean `traces.enabled` controls whether the destination receives traces. It is true by default on create and can never be null. Removing it preserves whatever value the destination has, so turning traces back on requires `enabled = true` in the configuration.

**Emptying a workspace list depends on the block.** The `workspaces` attribute has the optional blocks `all`, `include` and `exclude`. The last two take `workspace_ids`, a set of up to 100 `wrkspc_...` IDs. With no IDs, `include` covers no workspace at all and `exclude` covers every one. The order of the IDs does not count.

**Replacing a destination can fail on an archived workspace.** An archived workspace that is already in `workspace_ids` is allowed to remain, but replacement fails until it is removed from the configuration. Adding an archived workspace to the list is not possible.